**I'm new to this. My company's policy check blocked my message in claude.ai. Can I just send a cleaned-up version underneath it?**

No, don't send the corrected copy as a new message. The block comes from Inference hooks, which let a Claude Enterprise organization's AI security server allow or deny prompts, and each request carries the whole conversation, so the denied message would be sent again.

Edit the denied message itself, or an earlier one. Opening a new chat works too. This holds for claude.ai, including Claude Desktop and the mobile apps.

Watch the attachments: on the web and in Claude Desktop, an edit resends the files attached to that message unless you remove them. If the denied content was in a file, take the file off while editing.